`supplier-quote-request` builds the RFQ (request for quotation) package for an alternate source in step 4 of the `supplier-escape-to-alternate-source` chain in Anthropic's Claude for Manufacturing plugin. The package contains the drawing and specification at the verified current revision, the demand picture, the quality clauses, the commercial terms and a response schedule that forces comparable bids. Gate 2 applies here: nothing goes outbound to a supplier until a person releases it.